Two outputs of the code-modernization plugin, the map and the delta catalog, can see nothing beyond the folder `legacy/$system` where the legacy code sits. A project or module reference, a shared include or a parent build file located outside that folder is therefore a dependency they miss without any warning. To surface these in advance, the modernize-preflight command lists them in its scope-boundary check, Check 6, under the name outbound dependencies.